**Our retention looks solid. Is that enough to count as "repeatable growth" by the standard in Anthropic's Founder's Playbook?**

Retention alone doesn't meet it. In Anthropic's Founder's Playbook, repeatable, channel-driven growth is one of the Launch stage exit criteria, and it requires acquiring users predictably through specific channels in addition to keeping the ones you have. The unit economics of that acquisition must also be understood. The playbook names three figures: CAC (customer acquisition cost), LTV (lifetime value) and payback period. A founder should know these numbers and be able to defend them. A company that retains users well but can't say which channels reliably bring in new ones hasn't satisfied this criterion yet.